Adspirer Search Ads, a plugin on the Claude marketplace that runs search campaigns on Google Ads and Microsoft Advertising (Bing Ads), is not limited to one brand or account. It manages multiple brands and client accounts. Its listing says it is built for two kinds of users: in-house teams and PPC (pay-per-click) agencies.